**Troubleshooting Guide: Reading the Sample Rows in a Tabular Review**

The tabular-review skill in the corporate-legal plugin of Anthropic's claude-for-legal repository tests its schema, the definition of the table's columns, before reviewing a whole batch. Claude is told to run 3–5 documents first and show the user the rows rather than fan out on an untested schema. Each schema column has a stable `id`, a human `label`, a `type`, a `prompt` and, for `classify` columns, an `options` list. The `prompt` is the question a reviewer reading the document would ask.

| Symptom in the sample | Fix |
|---|---|
| Most answers in a column are `unclear` | The prompt is ambiguous, so rewrite it |
| Answers in a `classify` column don't fit the options | Add options or change the column to `free` |
| A `verbatim` column returns paraphrases | Reinforce that it must be character-for-character |

Reading the first row correctly depends on knowing what the states mean. A cell marked `unclear` reports that something is in the document but can't be confidently classified, for example because of ambiguous drafting, a partial clause or conflicting provisions. A cell marked `not_present` makes a different claim: the document was read, the clause is not there, and Claude is confident the subject matter isn't addressed.

For the other two rows, a `classify` column returns one value from a fixed list, a `free` column returns a short free text summary, and a `verbatim` column returns an exact quote from the document.

After making fixes, Claude adjusts the schema, re-runs the sample and confirms with the user. The skill's stated reason is that this loop saves the user from a full run that has to be thrown out.